**An `EBADENGINE` warning while installing Claude Code**

When npm prints `EBADENGINE` during a Claude Code install, the Node.js version on the machine is older than the package asks for. With npm's default behavior this is only a warning, and the installation still completes. The stated requirement is Node.js 18 or later. The package that carries this requirement is `@anthropic-ai/claude-code`, which people who prefer npm install globally by running `npm install -g @anthropic-ai/claude-code@latest`. That command should be run without `sudo`, and npm 12 has a separate procedure.